**Stable status of raw-schema structured outputs, platform by platform**

Raw-schema structured outputs, in which Claude's response follows a JSON schema sent as plain JSON, have stable status on each of these platforms:

- Claude API
- Amazon Bedrock
- Amazon Bedrock (bedrock-runtime)
- Claude Platform on AWS
- Claude Models on Google Cloud (Anthropic managed)
- Claude Models on Google Cloud (Google managed)
- Microsoft Foundry